**Is there an Anthropic example of a chatbot that answers from my own documents stored in MongoDB? What does it actually build?**

Yes. The Claude Cookbook has a tutorial titled "How to build a RAG system using Claude and MongoDB", written by Richmond Alake and published on March 6, 2024. It builds a chatbot prompted to play a venture capital tech analyst. The bot is a naive RAG system. RAG stands for retrieval-augmented generation, which means that relevant text is retrieved from a database and given to Claude as context for its answer. In this tutorial, the knowledge source is a collection of tech news articles, so the analyst persona draws on those articles when it responds. The notebook is written in Python.